At a design agency, an account manager notices that a client's illustrations have been copied onto a merchandise site. She is ready to request their removal herself, but the drawings belong to the client, not to the agency.

Running `/ip-legal:takedown --send`, the send mode of the takedown skill in the ip-legal plugin of `anthropics/claude-for-legal`, brings her to this problem at Step 5, "Accuracy and agent authority." There the skill tells Claude to confirm the signer: who is sending the notice, on whose behalf, and whether they have authority to do so.

The check matters because a DMCA takedown notice includes a statement, under penalty of perjury, that the complaining party is authorized to act on behalf of the owner of an exclusive right that is allegedly infringed. The notice is drafted in Step 6, after this question has been asked.